The Prior Authorization Review Skill in Anthropic's anthropics/healthcare GitHub repository handles invalid codes with two rules under Lenient Mode, the default policy of its `rubric.md`. Invalid CPT/HCPCS codes, which identify procedures and services, lead to a PENDING recommendation with a request for code clarification or a corrected submission. Invalid ICD-10 codes, which identify diagnoses, also lead to PENDING, with a request for diagnosis code clarification. Neither problem produces a DENY recommendation in this mode.